An oncology case manager at a health plan wants to know which studies of a certain cancer treatment are running within driving distance of a member's home. The Clinical Trials MCP connector has a tool for this, `trials_search`, described in the Healthcare MCP Tool Reference of Anthropic's Prior Authorization Review Skill (`anthropics/healthcare` on GitHub).

`trials_search` searches ClinicalTrials.gov by condition, intervention, sponsor, location, status or phase. It also supports geographic radius search, which suits a question about distance from a place. The case manager can search on the condition or the treatment and use the radius option around the member's area. The tool returns up to 100 results, sorted by most recently updated, so the trials at the top are those whose records changed last.